# Decision Guide: Which Family of Zoom Video SDK Helpers Do You Need?

The root `IZoomVideoSDK` object exposes three families of Level 1 helpers, as grouped by the Windows singleton-hierarchy guide in the partner-built Zoom plugin (`anthropics/knowledge-work-plugins`). A helper is a feature object that you fetch from the root through a getter.

**If you are controlling your own streams, choose a core helper.** For media, use `getVideoHelper()`, `getAudioHelper()` or `getShareHelper()`. For messages, use `getChatHelper()` or `getCmdChannel()`. The group is completed by `getUserHelper()`, `getRecordingHelper()`, `getLiveStreamHelper()`, `getPhoneHelper()` and `getLiveTranscriptionHelper()`.

**If you are configuring devices and behavior, choose a settings helper.**

- Audio: `getAudioSettingHelper()` has `enableAutoAdjustMicVolume()`, `enableStereoAudio()` and `setEchoCancellationLevel()`.
- Device tests: `GetAudioDeviceTestHelper()`, spelled with a capital G, has `startMicTest()`, `startSpeakerTest()`, `playMicTest()` and the stop methods for the mic and speaker tests.
- Video: `getVideoSettingHelper()` has `enableHDVideo()`, `enableMirrorEffect()` and `setVideoQualityPreference()`.
- Sharing: `getShareSettingHelper()` has `enableGreenBorderWhenSharing()` and `setShareScreenSetting()`.

**If you need a special feature, choose an advanced helper.**

- Network type: `getNetworkConnectionHelper()`, then `getNetworkType()`.
- CRC devices: `getCRCHelper()`, then `callCRCDevice(address, protocol)`.
- Sub-sessions: `getSubSessionHelper()`, with `createSubSession(name)`, `joinSubSession(id)`, `leaveSubSession()` and `getSubSessionList()`.
- Incoming live streams: `getIncomingLiveStreamHelper()`, which binds, unbinds and starts a stream by `streamKeyId`.
- Broadcasting: `getBroadcastStreamingController()` for `startBroadcast()` and `stopBroadcast()`, and `getBroadcastStreamingViewer()` for `joinBroadcast(channelId)`.
- Real-time media streams (RTMS): `getRealTimeMediaStreamsHelper()`, returning `IZoomVideoSDKRTMSHelper*` with `startRealTimeMediaStream()` and `stopRealTimeMediaStream()`.